**Reducing form abandonment with co-browsing**

Customers abandon forms at high rates when a form is complex, when it confuses them, or when they lack confidence in the data they are entering. That is the problem as the Zoom plugin in Anthropic's knowledge-work-plugins repository frames it. Its proposed remedy pairs live visual guidance with privacy masking of sensitive customer data, both through the Zoom Cobrowse SDK. The plugin sets this out in its Form Completion Assistant guide, which names the Zoom Cobrowse SDK and Customer Support Co-Browsing as related skills.